A `.claude/skills` directory inside a package subdirectory is left out when Claude Managed Agents discovers skills in a mounted GitHub repository. The scan that runs at session start looks at the `.claude/skills` directory at the repository root. Skills stored under a package are not entirely out of reach, since they can still surface when the agent reads files within that subtree.